**`ChatBot.generate_message` in full**

`generate_message(messages, max_tokens)` is the only method of the `ChatBot` class in Anthropic's customer support agent guide that contacts the Claude API. Callers choose the history and the token limit. The model, the system prompt `IDENTITY` and the tool list `TOOLS` are fixed constants from `config.py`. On success it returns the Anthropic Python SDK response, and on any exception it returns a dictionary holding the error text.

```python
def generate_message(self, messages, max_tokens):
    try:
        response = self.anthropic.messages.create(
            model=MODEL,
            system=IDENTITY,
            max_tokens=max_tokens,
            messages=messages,
            tools=TOOLS,
        )
        return response
    except Exception as e:
        return {"error": str(e)}
```